Full backward compatibility was the claim made for the Model Context Protocol (MCP) change that aligned OAuth 2.0 Protected Resource Metadata discovery with RFC 9728. That change is SEP-985, a Standards Track proposal dated 2025-07-16. Anyone implementing MCP authorization today should read it as history and not as the rulebook, because its status is Final and it preserves only the design that was accepted. For binding requirements, including anything changed later, implementers consult the current MCP specification and changelog.